**Q: One script, five tool calls, one of which needs confirmation. Is the permission check per script or per call? (Claude Managed Agents, async tools)**

**A:** Per call. With async tools in Claude Managed Agents (beta, header `managed-agents-2026-04-01`), the agent calls tools from scripts, and permission policies apply to each call that a script makes. The call that needs confirmation doesn't start until you allow it. The wait reaches only the code that needs that call's result, so the other four calls can continue if they don't depend on it, although the server can delay a call. For a custom tool, the hold is yours to implement: keep the call in your client until you allow it.